**Q: People keep hitting their usage limit in Claude Desktop and then messaging random IT staff. Is there a way to send them to the right place? We're on a third-party deployment.**

Two settings cover this, and both arrived for third-party (3P) deployments in Claude Desktop v20.24353.0 (2027-01-05).

`usageLimitRequestUrl` is a link to your organization's own page, where users who have reached a limit can ask for more. `organizationHelpContact` names the person or team that users can ask for help; it was added only for deployments without the Enterprise Admin Console.

Before either one goes into a device profile, update all of your devices.